**Client-side second pass (Claude Managed Agents, beta)**

A client-side second pass is extra model work that an application triggers after an agent has answered: a re-check loop, another session, or another model call that checks the answer, votes on it or asks for another answer. For a Claude Managed Agents agent that handles one question at a time, such as a support agent, this pattern should be avoided just like a roster of checker subagents. The reason is the same in both cases: the pass adds to the cost of every answer.